Users of an accountant's document-search tool pick a folder during installation, yet his server code never sees the choice. He had assumed the value would arrive automatically under some prefixed variable name.

His tool is an MCPB bundle, a local MCP server packaged with its runtime, and MCPB has no auto-prefixed environment variables. There is no `MCPB_CONFIG_*` convention. Values from `user_config`, the manifest block that defines install-time settings, must be wired to the environment explicitly in `server.mcp_config.env`. The names the server reads are exactly the names declared there.

He adds a mapping to the v0.4 manifest:

```json
"env": {
  "ROOT_DIR": "${user_config.rootDir}"
}
```

His Node server then reads the folder as `process.env.ROOT_DIR`, with no prefix added.